# Worked example: choosing an inference geography in Python on Claude Platform on AWS

An inference geography determines where a model runs for a request. Claude Platform on AWS, the Anthropic-operated Claude platform accessed through AWS, has two. US keeps inference within US data centers and applies a 1.1x pricing multiplier. Global lets inference route to any Anthropic-operated data center worldwide at standard pricing.

This Python SDK call pins one Claude Opus 5.6 request to the US:

```python
from anthropic import AnthropicAWS

client = AnthropicAWS()
message = client.messages.create(
    model="claude-opus-5-6",
    max_tokens=1024,
    inference_geo="us",
    messages=[{"role": "user", "content": "Hello!"}],
)
print(message)
```

The client takes its region and workspace from the `AWS_REGION` and `ANTHROPIC_AWS_WORKSPACE_ID` environment variables. Consider three variations.

**The request as written.** Inference stays in US data centers. Usage that would cost $10.00 at standard pricing costs $11.00 with the 1.1x multiplier.

**The `inference_geo` line removed.** The workspace now decides. If it has a `default_inference_geo` configured, the request uses that value. With no default configured, the request uses `global` and standard pricing applies. The default is one of two workspace-level inference geography controls, and the other is `allowed_inference_geos`.

**The model changed to `claude-haiku-4-5`, with `inference_geo` kept.** The request returns a 400 error. The parameter is supported on Claude 4.6 and later models, and Claude Haiku 4.5 is an earlier one. To send the parameter, select a later model such as `claude-sonnet-4-6` or `claude-opus-5-6`.